The Neon plugin in the Claude marketplace manages Neon projects and databases. According to its listing, it relies on two things for this: an agent skill with the identifier `neon-postgres`, and the Neon MCP Server. While the listing's headline refers to the Neon agent skills in the plural, `neon-postgres` is the one skill that it identifies by name.